**Can our connector assume that every person arrives having clicked Continue with Claude, and retire the ordinary login form?**

No. Claude's dialog box with **Continue with Claude** doesn't appear for everyone who adds a connector, so the login page must stay functional. Your authorization server displays it when the person is logged out of your product and Claude's request (its authorization request for access to their account) carries no `idp_hint=claude`. Two paths lead out of that page. Clicking its Claude button moves on to your sign-in request to `auth.claude.com`, which asks who the person is. Logging in any other way goes to your permission screen, where the person allows the OAuth client to access their account. Signing in with Claude is in beta, and its behavior can change.